# Building a streaming turn in three layers (Claude Managed Agents, C#)

This walkthrough assumes a C# `client` and an existing Managed Agents `session`. Managed Agents is in beta. Its methods sit under `client.Beta` and add the beta header themselves.

**Layer 1: one way to send.** Every event that the client sends to the session can pass through a single helper.

```csharp
using Anthropic.Models.Beta.Sessions.Events;

var events = client.Beta.Sessions.Events;
Task Send(BetaManagedAgentsEventParams e) => events.Send(session.ID, new() { Events = [e] });
```

**Layer 2: listen, then speak.** The server-sent events (SSE) stream carries only events that occur after it connects, and nothing earlier is replayed. Plain `StreamStreaming` postpones the connection until the first read, so open the stream through `WithRawResponse` and send the message afterwards.

```csharp
using var stream = await events.WithRawResponse.StreamStreaming(session.ID);
await Send(new BetaManagedAgentsUserMessageEventParams
{
    Content = [new BetaManagedAgentsTextBlock { Text = "Write a function that reverses a linked list" }],
});
```

**Layer 3: unwrap and finish.** The concrete event type is in `e.Value`, and each content block of an agent message has a `.Value` too.

```csharp
bool done = false;
await foreach (var e in stream.Enumerate())
{
    switch (e.Value)
    {
        case BetaManagedAgentsAgentMessageEvent message:
            foreach (var text in message.Content.Select(b => b.Value).OfType<BetaManagedAgentsTextBlock>())
                Console.WriteLine(text.Text);
            break;
        case BetaManagedAgentsSessionStatusIdleEvent idle:
            Console.WriteLine($"Idle: {idle.StopReason.Type.Raw()} {idle.StopDetails}");
            done = idle.StopReason.Value is not BetaManagedAgentsSessionRequiresAction;
            break;
        case BetaManagedAgentsSessionStatusTerminatedEvent:
            done = true;
            break;
    }
    if (done) break;
}
if (!done) throw new IOException("The stream ended before the turn did; reconnect.");
```

The last line matters because a stream can close while the turn is still running. If `done` is false at that point, reconnect without sending the message again. The idle log line explains why the session stopped, and `StopDetails` can show a refusal.

This skeleton has no cases for tool calls. An agent whose calls can pause for approval, or that has custom tools, needs those cases added to the `switch`.